Suppose Claude asks an application to run `send_email` and supplies a recipient and a message body. Claude generated those values, but the application's own code carries out the send. An application built on the Claude API should always inspect such values first, for example by confirming that the required fields exist and that the recipient looks like an address, and execute the tool only afterward. This check, placed ahead of execution, is called validating tool inputs.